**Why an agent definition with MCP servers gets rejected**

An agent definition is refused by the API if it contains an unreferenced server or a dangling toolset. An unreferenced server is a Model Context Protocol (MCP) server that no toolset points to. A dangling toolset names a server that was never declared. In Claude Managed Agents (beta), the fix is to pair each `mcp_servers` entry with an `mcp_toolset` in `tools` whose `mcp_server_name` equals the server's `name`. A server named `github` needs this item in the Python `tools` list:

```python
{"type": "mcp_toolset", "mcp_server_name": "github"}
```